**Registering a key held in Azure Key Vault**

When the key for a Claude Platform customer-managed encryption key (CMEK) setup lives in Azure Key Vault, collect the tenant ID of the vault, the address of the vault, and the name of the key. The Admin API receives them as `tenant_id`, `vault_uri`, and `key_name`. In the Python SDK, `client.organization.external_keys.create` takes them inside `provider_config` with the type `"azure"`.

```python
client = anthropic.Anthropic()

azure_config = {
    "type": "azure",
    "vault_uri": "https://<vault-name>.vault.azure.net/",
    "key_name": "<key-name>",
    "tenant_id": "<tenant-id>",
}
key = client.organization.external_keys.create(
    display_name="<friendly-name>", geo="us", provider_config=azure_config
)
```